While reviewing a pull request for a tabletop role-playing companion app, a TypeScript developer sees a colleague change the spell-lookup output mid-loop and never add it to the history. It looks like a forgotten step.

The code is correct. In the TypeScript SDK's tool runner (beta), the helper that runs tools when Claude requests them, `await runner.generateToolResponse()` returns the runner's own cached tool response. Changes made in place are therefore kept: the runner automatically appends the assistant message and the mutated response. No `pushMessages` call is needed.

```typescript
for await (const message of runner) {
  const toolResultMessage =
    message.stop_reason === "tool_use" ? await runner.generateToolResponse() : null;

  if (toolResultMessage && typeof toolResultMessage.content !== "string") {
    for (const block of toolResultMessage.content) {
      if (block.type === "tool_result") {
        block.cache_control = { type: "ephemeral" };
      }
    }
    // nothing to push
  }
}
```

Python differs: there the edited response is passed to `runner.append_messages()`.